A desktop support engineer sits at a managed MacBook, looking for some visible sign in the app that the organization's new HIPAA configuration has taken effect. The top of the window shows nothing.

Claude Desktop signals the configuration with a **HIPAA configured** label. After the Primary Owner applies the HIPAA configuration, quit Claude Desktop and open it again, then check the account menu, where the label appears. The title bar shows it as well, but only for members who don't have unified Claude. On a Mac, the title bar's label is visible only with the sidebar open, so the engineer should open the sidebar before concluding that it's missing. The label is the same under the unified HIPAA configuration and the earlier (local mode) one, so it shows that one of them is applied without saying which.